**Tests finish just as the user types something**

A test run completes, and the user has also written "Which failure should I fix first?" Your application, which uses async tools on the Claude Messages API to deliver slow tool outcomes later, is sending both in its next request. Where does the question belong? Place it last. Whenever new user text shares one `user` message with `tool_result` blocks, the blocks go at the front and the text goes after them.